**Q: Got a `uprof_` ID for my customer. How do I attach it to Claude API calls?**

Put the user profile ID in the `anthropic-user-profile-id` header, and do so on every request made for that end customer. A request without it isn't attributed to any customer. The SDKs and the `ant` CLI offer a `user_profile_id` argument for this purpose, spelled in each SDK's casing. In Python, where `profile` is the object returned by `client.user_profiles.create`:

```python
message = client.messages.create(
    model="claude-opus-5-6",
    max_tokens=16000,
    messages=[{"role": "user", "content": "Hello"}],
    user_profile_id=profile.id,
)
```

Amazon Bedrock is the exception: there the ID goes in a top-level `user_profile_id` body field, on the models and endpoints that take it.